**A field rep's week with Badger AI, in sequence**

Badger AI is the AI layer that Badger Maps adds to its field sales platform. According to the Badger Maps (Standard) listing in the Claude marketplace, teams choose which of its features to opt into based on their workflow, from AI-built routes to automated CRM updates, with the goal of leaving reps more time to sell. The sequence below assumes a rep whose team has opted into the three features the listing describes in detail. Every behavior shown is as Badger Maps describes it.

**Planning the week.** The AI Route Planner analyzes the rep's accounts and builds the whole week automatically. It ranks stops on three criteria: the date of the last visit, follow-up status, and the size of the opportunity. Meetings that are already in the rep's calendar serve as the fixed points, and the plan is built around them.

**Before leaving for the field.** Automated Scheduling Emails come into play while the rep has yet to set out. Badger AI analyzes the routes and sends targeted email blasts to prospects located in the areas the rep will visit.

**On the road.** By this point, Badger Maps says, meetings are already being set up, and they fit around the schedule the rep already has.

**Between meetings.** Automated Follow-Up Emails work from the rep's meeting notes. Badger AI reads the notes, then drafts and sends a personalized follow-up email to every customer automatically.